The Claude Help Center, at support.claude.com, took its name on September 16, 2025. Before that date it was called the Anthropic Help Center and its address was support.anthropic.com. The rename was one of several changes made when Anthropic unified its developer offerings under the Claude brand, a move that updated names and URLs while API endpoints, headers, environment variables, and SDKs remained the same.